**AWS SigV4 credential type in Claude Tag**

AWS SigV4 is one of the credential types on Claude Tag's custom connector form, which connects services missing from the **Add a connector** list. It is for AWS service APIs such as S3, Lambda, and DynamoDB. Agent Proxy, the component that attaches stored credentials to Claude's outbound requests, reads the AWS service and the signing region from the request's hostname. It then signs each request with the stored credential at the boundary, so neither the model nor the sandbox where Claude's session runs holds the keys.